Encryption keys and buckets for Claude Models on Google Cloud (Google managed) can't be set with a Console Admin API key under any state of the API key exception. The key has no user or service account behind it, so **Allow API keys to perform sensitive actions** leaves it blocked whether the request names a Google project number or a single user profile. The two requests concerned share a final segment: `POST /v1/organizations/providers/google/projects/{project_number}/data_controls` and `POST /v1/user_profiles/{user_profile_id}/providers/google/data_controls`.